**Q: My teammate says we should work out up front how many tool calls each task needs and code that many Claude API requests. Is that how it's done?**

No. A fixed sequence of one request plus one follow-up works only when the tool is called exactly once, and real tasks often need more. A calendar agent on `claude-opus-5-6` might create an event, read the confirmation that comes back, and then create a second event.

Whenever more than one call is possible, use an agentic loop: a `while` loop that runs the requested tools and feeds back their results until the response's `stop_reason` is no longer `"tool_use"`. In Python the condition is `while response.stop_reason == "tool_use":`. The body might execute once or several times, depending on how Claude breaks the task down, and your code doesn't have to know the count beforehand.